A community radio station's playlist app contains start-up code that tries to create its scheduling agent, update it if something changed, and then serve presenters. The developer wants to know which of those duties the app should keep.

The recommended Claude Managed Agents workflow splits them in two. The control plane means creating and updating agents and environments. It belongs to the `ant` CLI, which syncs version-controlled definition files through `ant apply`. The data plane means running sessions with the stored agent ID, and it belongs to application code.

For the station, a change to the agent's definition is made in a file and synced with `ant apply`. The TypeScript app drops its create-and-update logic and keeps calls like this one:

```typescript
const session = await client.beta.sessions.create({
  agent: storedAgentId,
  environment_id: storedEnvironmentId,
  async_tools: { type: "enabled" },
});
```

Both IDs are saved values from the earlier provisioning.